**`tool_result_max_bytes` and its counterpart for inputs**

`tool_result_max_bytes` limits the bytes returned for each tool result, and `tool_use_input_max_bytes` does the same for each tool call's input, on the Claude Enterprise Compliance API endpoint `GET /v1/compliance/apps/sessions/local/{session_id}/messages`. Omitting either one means 10,000 bytes. A value of `-1` requests the server maximum, about 1 MiB for each string, and any number above that maximum is clamped to it. Sending `0` produces 400 Bad Request.

```bash
curl --fail-with-body -sS -G \
  "https://api.anthropic.com/v1/compliance/apps/sessions/local/clls_01HxKpLmNoPqRsTuVwXyZaBc/messages" \
  -H "x-api-key: $ANTHROPIC_COMPLIANCE_ACCESS_KEY" \
  -H "anthropic-version: 2026-10-21" \
  --data-urlencode "tool_result_max_bytes=-1"
```